**Managed policy location for Claude Code's CLAUDE.md**

The managed policy location is the path where an organization places the CLAUDE.md instruction file that Claude Code applies to all users on a machine. It differs by operating system:

| Platform | Path |
| :- | :- |
| macOS | `/Library/Application Support/ClaudeCode/CLAUDE.md` |
| Linux and WSL | `/etc/claude-code/CLAUDE.md` |
| Windows | `C:\Program Files\ClaudeCode\CLAUDE.md` |

After creating the file, administrators distribute it across developer machines with a configuration management system such as MDM, Group Policy, Ansible, or a similar tool.